At the time of the 2026-10-08 audit of the single-agent-loop-kit support-desk example, `backend.create_return` made no eligibility check (`backend.py:154-155`). A line of prompt text, "NEVER create a return unless eligible", was the only enforcement of that limit. The audit's remedy was to put the check inside the tool, to express the list of return reasons as an enum in the tool schema, and to remove the persona and its forced greeting. These points make up most of the returns entry in the prompt notes of PLAN.md.